`developer` and `user` are roles that narrow what a person sees on a self-hosted Claude Managed Agents server. In the server's browser console, both roles see every environment. For agents, sessions, vaults, memory stores, and skills, the view shrinks to items the person created under their own sign-in. Administrators have no such limit and see everything on the server. The API follows these same role rules.